Connector usage for a Claude Enterprise organization arrives in pages, because `GET /v1/organizations/analytics/connectors` (Get Connector Usage) uses cursor-based pagination. The activity rows for the current page are in an array called `data`. A client can tell whether more rows remain from the only other top-level field, `next_page`: a string there is an opaque cursor to the following page, while null means the results are finished.